Yesterday Grace's Windows meeting recorder signed in fine. Today it gets an answer from Zoom, but the answer is just the number 3.

The Zoom plugin in Anthropic's knowledge-work-plugins repository lists the codes that the Zoom Meeting SDK for Windows delivers through `onAuthenticationReturn()`. Code 3 is `AUTHRET_OVERTIME`, meaning the JWT token has expired, and the solution is to regenerate it with a fresh timestamp. The neighboring codes are worth knowing too. Code 0, `AUTHRET_SUCCESS`, means authentication worked. Code 1, `AUTHRET_KEYORSECRETEMPTY`, means the JWT token or app secret is empty, so the token string should be checked. Code 2, `AUTHRET_JWTTOKENWRONG`, means the JWT format or signature is invalid, which calls for regenerating the token and verifying the app credentials. Grace creates a new token and runs the recorder again.